**I'm planning our Claude for Office access rules and want to know what a rule can target. Is it only documents, and will new kinds of target need a different setting?**

In the add-in's `access_policies` list of allow/deny statements, the `resource` is what adds granularity, and today it is always a document. Its `type` is either `open_file` or `uploaded_file`. The document is identified by its Microsoft Purview sensitivity label or, for the open document, by its file path. That `type` field is the extension point. According to the access-policies command in Anthropic's claude-for-msft-365-install plugin, further resource types plug into the same statement shape, so they do not need a new config key.